Search results for a Claude Managed Agents agent can be localized by telling the web search tool roughly where the user is. A configuration may give a `city` name, a `region` or state name, a `country` as an uppercase two-letter ISO 3166-1 code, and a `timezone` as an IANA identifier, for example "America/Los_Angeles"; each is an optional string. In the Anthropic Terraform provider's `anthropic_beta_agent` resource, these fields make up `tools.agent_toolset_20260401.configs.web_search.user_location`.

```terraform
# inside tools.agent_toolset_20260401.configs.web_search
user_location = { country = "US", timezone = "America/Los_Angeles" }
```